**The eval-audit-and-sweep skill: purpose and scope**

An LLM evaluation suite, or eval, is a set of test tasks together with a way of scoring a model's answers to them. The eval-audit-and-sweep skill is a set of instructions that guides Claude Code in working with an eval that a user already has. It lives in Anthropic's GitHub repository anthropics/cwc-workshops, inside the rightmodel folder, at `.claude/skills/eval-audit-and-sweep/SKILL.md`. Anthropic published it as an example exercise for the "Picking the Right Model" workshop at the Code with Claude conference. The workshop materials are not maintained, and they do not accept contributions.

The skill's description names two situations in which it should be used. In the first, a user wants to audit the quality and reliability of an existing eval suite. In the second, a user wants to learn which Claude model and which inference parameters deliver the best quality-per-dollar and quality-per-second on their specific task, and the method is a parameter sweep, meaning repeated runs of the eval under different configurations.

Those two situations correspond to the two phases of the playbook, whose overall aim is trustworthy cost-quality numbers. Phase 1 examines the eval for common reliability issues. Phase 2 wraps the eval in a sweep across models and parameters and ends with a recommendation. The phases are independent, so a user can request the audit by itself, the sweep by itself, or the two together.

No particular eval tooling is assumed. Because the guidance is framework-agnostic, the skill describes itself as applicable to any eval framework, and it lists custom harnesses, tau-bench, inspect-ai and pytest-based evals as examples.